Finding out which Claude Enterprise users are locked out by a spending cap at this moment takes a click on "Blocked right now." The number of people getting close to their cap appears as "Near their limit." The organization's total days of blocked usage for the month, set against the same day of the previous month, is "Member-days lost this month." All three figures head the "Blocked by a spend limit" section in Organization settings > Usage, which is built for usage-based Enterprise plans.